An engineer building a security dashboard for a game studio fetches raw responses from the studio's signed record of access events on Claude Platform. He starts guessing at the layout from samples so that he can write a parser.

Guessing is unnecessary, because the Access Transparency transparency log uses open wire formats. This beta log, part of Access Transparency for eligible customers, is read through the Compliance API. Two specifications define its tiles, entry bundles, and checkpoints: C2SP tlog-tiles (https://c2sp.org/tlog-tiles) and C2SP signed note (https://c2sp.org/signed-note). Tiles are static, cacheable pieces holding hashes and entries, and a checkpoint is a short signed statement committing to every entry so far.

He can write his parser against those two specifications or reuse tooling built for tlog-tiles. A tlog-tiles client that supports ECDSA note keys can compute proofs from hash tiles, given a thin wrapper that sends the `x-api-key` and `anthropic-version` headers.